**How big is the computer use migration? Trying to estimate the ticket.**

*Currently: Claude Sonnet 5.5 on Amazon Bedrock with `computer_20251124`. Target: Claude Sonnet 5.6.*

Plan for two pieces of work. The first is the tool itself. Claude Sonnet 5.5 accepts `computer_20251124` on Amazon Bedrock, but Claude Sonnet 5.6 returns a 400 error for it, and computer use on the newer model requires the `computer_toolset_20260801` toolset. The second is your agent loop, which needs updating as part of the move to the toolset, so the ticket is larger than a string replacement.

For rollout, introduce the toolset in new conversations. Changing tools partway through a conversation can fail the API's check on returned thinking blocks, which gives a 400 error by default on Claude Sonnet 5.6.